**`/loop` in Claude Code**

`/loop` is Claude Code's in-session way to schedule work. It runs on the user's machine, can reach local files, and can repeat as often as every 1 minute. Two things must hold for it to run: the machine has to be on, and a session has to be open. It takes its MCP servers and permission prompts from that session. After a restart it is restored on `--resume`, though there are exceptions.